# Walkthrough: putting an orchestrated Claude team on a clock

Suppose a job covers many independent documents that together exceed one context window, and it runs too slowly. These steps cover both the architecture and the time pressure on Claude Platform.

**1. Confirm that the work suits an orchestrator.** In the orchestrator strategy, a frontier model runs the loop: it plans, dispatches and synthesizes, and it delegates the bulk work. The shape fits work that fans out over genuinely independent files, documents or cases, above all when there is more than one context window of it. Spend on the frontier model grows with how hard the pieces are to coordinate.

**2. Make the pairing prove itself.** Two models are worth the build only if they beat the single model's whole curve of score against spend. On your workload, compare the pairing with the same model at lower effort and with the next model down working alone.

**3. Add two time signals.** Say that time matters, in either the first `user` message or the system prompt, and show the elapsed time on every request. Together these aim to make an agent finish sooner and cost less. The Claude Cookbook recipe "Multi-agent teams under latency pressure and budgets" has working code that applies both to a team of agents.

**4. Expect uneven savings.** In Anthropic's measurements the gain was largest on DRACO research tasks. The typical task took only 14% less time on HLE and 7% less on an internal physics set, where the score dropped 3.0 points. Setting effort to `low` saved more time and cost than the two signals, and lost more score.

**5. Score before shipping.** The signals can cost quality, so run your own tasks with and without them before adopting them.